`packages`, part of a cloud environment's `config` in Claude Managed Agents (beta), is keyed by package manager, and each key holds a list to install before the agent uses the sandbox. In Python:

```python
"packages": {
    "pip": ["pandas", "numpy", "scikit-learn"],
    "npm": ["express"],
}
```

Valid keys, in the alphabetical order in which the managers run, are `apt` (system packages via apt-get), `cargo` (Rust), `gem` (Ruby), `go` (Go modules), `npm` (Node.js) and `pip` (Python). With `limited` networking, also set `allow_package_managers` to `true`.